**Tracking recurring scans on a Claude Code Security project**

To see when a Claude Code Security project gained, swapped or lost its recurring scan schedule, query the Compliance API's activity feed at `GET /v1/compliance/activities`. Setting a schedule and replacing a schedule both produce `claude_code_security_scan_schedule_updated`. Deleting the schedule produces `claude_code_security_scan_schedule_deleted`. A user pausing or unpausing scheduled scanning is filed under a different type, `claude_code_security_scan_project_updated`.